Tool result handling on the Claude API, with thinking on and interleaved thinking off, ends in a text-only reply. Once the tool results have been passed back, Claude answers without producing another thinking block, and it does no additional thinking until the next `user` message. Interleaved thinking, the feature that allows thinking between tool calls, is the exception that changes this behavior.